Signing in again resolves a family of Claude Code messages about an organization's in-app cloud provider sign-in. The developer types `/login`; VS Code users run `claude auth login --organization-gateway` in a terminal. It is the step when a message starts with `Your sign-in to Google Cloud has ended` or `The request to renew your sign-in to Google Cloud was refused`, or the same wording with Microsoft Foundry in place of Google Cloud. It also clears `You are not signed in to Google Cloud` and `You are not signed in to Microsoft Foundry`.